**Q: With Enterprise Frontier Safeguards, where do inputs and outputs live, and who holds the encryption keys?**

They live in storage that either the company building on Claude or its customer brings. Under Anthropic's Enterprise Frontier Safeguards (EFS), once inputs and outputs are delivered to that storage, neither Anthropic nor the cloud provider keeps a copy. Whichever party supplies the storage is the storage owner, and the keys belong to it: the storage owner encrypts safety data with its own keys. The same party also configures the access policies and the audit logging for that storage.